**Why wouldn't I just leave effort turned all the way up in the Claude app? I assumed higher effort costs nothing extra.**

Higher effort does have a cost, in both time and usage. The effort level in the Claude app controls how much thinking Claude applies to a response. Raising it gets you more thorough responses, but those responses take longer to arrive and use more tokens. Because of the extra tokens, you'll reach your usage limits faster than you would at a lower level. If most of your messages are simple questions or general writing, they don't need the extra effort, and a lower level stretches your usage further.